"Revoke an unused certificate" is the procedure to follow, together with an Owner, when nobody can account for a certificate authority (CA) listed on a Claude Enterprise MCP tunnel. It first rules out an old CA that an install still serves. If the CA remains unexplained after that check, also respond to the tunnel as compromised, even if the Owner revoked the CA.